Visitors wander up to a planetarium's question kiosk in small groups, often twenty or thirty minutes apart. Each question goes to Claude from a Java service with the same lengthy exhibit guide as the system prompt, and the developer wants that guide to stay reusable across the gaps.

Prompt caching with a one-hour TTL (time to live) fits. In the Claude Java SDK, the system prompt is passed as a `TextBlockParam` whose `CacheControlEphemeral` marker sets the TTL:

```java
.systemOfTextBlockParams(List.of(
    TextBlockParam.builder()
        .text(longSystemPrompt)
        .cacheControl(CacheControlEphemeral.builder()
            .ttl(CacheControlEphemeral.Ttl.TTL_1H)
            .build())
        .build()))
```

The `.ttl(...)` call is optional, and it also accepts `TTL_5M`, the five-minute value. Because the kiosk's quiet spells run longer than five minutes, `TTL_1H` is the matching choice. The plain `.system(String)` overload cannot carry cache control, so the list form is required.